Sofia joined the data team today. She signs in without trouble, but her Claude Code requests fail with `API Error: 400 you aren't in a group that can use this gateway. Ask your administrator to add you to one`.

Claude apps gateway returns this error when every upstream (a model provider behind the gateway) has a `groups` list and the developer's session carries none of the listed groups. Her administrator has three options:

- Add Sofia to a listed group in the identity provider (IdP). The gateway reads groups again at her next token refresh.
- List an upstream with no `groups` last, so it serves everyone else.
- Set `oidc.userinfo_fallback: true` if the IdP omitted groups and its userinfo endpoint returns them.

The third option fits the case where Sofia already belongs to a listed group.